Finance developer Anneliese built a dashboard of Claude spend by cost code. Its dollar figures first looked a hundred times too large, and after she fixed that, the monthly total seemed low.

Her data comes from the Analytics API cost report, `GET /v1/organizations/analytics/cost`, grouped by project tags, which label projects with codes and are in beta on Claude Enterprise plans. Amounts in this report are in cents and can include fractions of a cent, so she divides by 100 for dollars and keeps the decimals. They already include the organization's discount, which shouldn't be subtracted again, and they may not match the invoice.

Paging can explain the low total. Each call returns up to 1000 rows, and when `has_more` is true she must keep paging or the totals come up short. The API is in beta, so paths and names may change.